A signed JWT from your identity provider is the input; a credential for the Claude API is the output. In between, Anthropic checks the JWT against trust rules that your organization set up in the Claude Console. What comes back does not last long, acts as one of the organization's service accounts (identities for software, with IDs like `svac_...`), and covers exactly one workspace. This credential is the Anthropic access token returned by Workload Identity Federation.